Mei writes firmware and uses Claude Desktop on third-party (3P) through her company's LLM gateway, which requires a client certificate. Some time ago she added her certificate and key to her personal settings file, and the Code tab has worked since. When she switches to the Claude tab to draft a design note, the session fails with `No required SSL certificate was sent`.

That split, with the Code tab working and the Claude tab failing, is the cue to check whether `CLAUDE_CODE_CLIENT_CERT` and `CLAUDE_CODE_CLIENT_KEY` are set in `~/.claude/settings.json`. Mei finds both there. Sessions in the Claude tab don't read that file, so they have no client certificate to send. Each `CLAUDE_CODE_CLIENT_*` variable has to be moved to Claude Code managed settings. The same check applies when the Claude tab shows `Unable to connect to API (EPROTO)`.